The primary stream of a Claude Managed Agents (beta) session also receives four kinds of events from the threads of a workflow run, the execution of an agent-written program that runs many agents:

- `session.thread_created`
- `session.thread_status_running`
- `session.thread_status_idle`
- `session.thread_status_terminated`

A run thread's message events aren't among them and stay on that thread's own stream. Thread webhooks for a run's threads are sent as they are for any child thread.